**Get Federation Rule with curl**

The Claude API's Get Federation Rule endpoint retrieves one workload identity federation rule and can be called from a shell:

```bash
curl https://api.anthropic.com/v1/organizations/federation_rules/$FEDERATION_RULE_ID \
    -H 'anthropic-version: 2026-10-21' \
    -H "Authorization: Bearer $ANTHROPIC_API_KEY"
```

`$FEDERATION_RULE_ID` holds the rule's `fdrl_...` ID. Despite its name, the variable `$ANTHROPIC_API_KEY` must contain an OAuth access token with the `org:admin` scope, since Admin API keys are not accepted here. A successful call returns status 200 with the rule as JSON.